Reading and changing an organization's Compliance Settings in the Claude API both happen at `/v1/organizations/compliance_settings`. A `GET` to that path retrieves the settings, and the beta Organization endpoints call this Get Compliance Settings. Sending a `POST` to the same path changes them, under the name Update Compliance Settings.